**`search_preprints` and `get_categories` in Claude's bioRxiv connector**

`search_preprints` is the tool of Claude's bioRxiv connector that discovers preprints by date range, by subject category or among recent submissions. Neuroscience, genomics and immunology are examples of categories. Each result comes back with its DOI, title, authors, abstract and category. `get_categories` complements it by listing all 27 bioRxiv subject categories that are available for filtering searches, from animal behavior to systems biology.